`MOST_SCRIPTS` is the per-line cap on how many scripts Claude Code's privacy mod picks out when it checks shell calls for the user's email address beside a word that declares who is calling. Scripts are found by a word match, not a parser: relative names with a script's extension, and `./name` with no extension, one level only. Only the line a shell tool runs is searched, not a field such as `description`. This search closes the case of a script made any way and then run.